`anthropic_version` is a JSON body field that sets the API version for Claude's beta token counting request on Google Cloud (Google managed). It sits next to `model` and `messages`:

```json
{
  "anthropic_version": "2026-10-21",
  "model": "claude-opus-5-5",
  "messages": [{"content": "Hello, world", "role": "user"}]
}
```

The token counting requests for Amazon Bedrock, Claude Platform on AWS, Google Cloud (Anthropic managed) and Microsoft Foundry do it differently. They send the same version as an HTTP header, `anthropic-version: 2026-10-21`, spelled with a hyphen.